Commercial Legal, a plugin in the Claude marketplace, names nine items under "What's included" in its listing. The first six are amendment-history, cold-start-interview, customize, escalation-flagger, matter-workspace and nda-review. The remaining three are agents: deal-debrief, playbook-monitor and renewal-watcher. Of the agents, deal-debrief and renewal-watcher run weekly by default, while playbook-monitor is triggered by data.